**I've got 300 records to process with subagents. Do I need to write logic that feeds them through in chunks?**

Not if dynamic workflows are on. In Claude Managed Agents (beta), a roster (the agents a coordinator delegates to) works through session threads, and a session holds 25 child threads at once, so a roster would have to take 300 records in batches. A dynamic workflow run, where the server executes in the background a program the agent wrote to run many agents in phases, finishes a job with more pieces than the roster can run at once without batching. Enable it with `multiagent: {"type": "multiagent_20261001", "workflows": {"type": "enabled"}}`, say in the `system` prompt when to start a run, and set a session budget, because each agent in the run uses tokens.